**Telling Claude Code request types apart at a gateway**

Session titles, classifiers, and summaries are side requests, and Claude Code labels them `auxiliary`. The request that summarizes a conversation to compact it is labeled `compaction`, an agent inside a workflow gets `workflow`, a subagent's turn gets `subagent`, and a main-conversation turn gets `main`. Once gateway hint headers are active, no request goes without one of these labels. That needs v2.1.273 or later and, except on a direct Anthropic API connection, `CLAUDE_CODE_GATEWAY_HINT_HEADERS=1`. The label is the value of `x-claude-code-request-class`.